**When the fallback limit finally trips on a frozen MCP call, what does that call end up as? A silent drop? A partial answer?**

It ends up as an error tool result. On a Claude Managed Agents (beta) self-hosted worker whose MCP client has no timeout, a hung call to a wrapped MCP server is resolved by a backstop, a fallback limit that you didn't set on the client yourself. The firing of that backstop is the moment the error tool result appears. Before then the hung call produces no error tool result, so an absence of errors in the first seconds doesn't show that the call is healthy. The wait depends on the SDK: about a minute in TypeScript, and 325 seconds in both Python and Go.